**A Bedrock or profile session in Claude Code won't start on a restricted machine**

If an Amazon Bedrock session, or another cloud provider session, is blocked under a login restriction, look for a leftover credential: an API key saved from a past Claude Console login, or an `apiKeyHelper`, `ANTHROPIC_AUTH_TOKEN` or `ANTHROPIC_API_KEY` credential. Removing it lets the session start, subject to the cloud provider's access policies. Anthropic profiles and federation credentials follow the same rule, being blocked only when such a credential sits alongside them, and a profile's organization goes unchecked. The Claude Code settings behind this behavior are `forceLoginOrgUUID` and `forceLoginMethod`.